**Anthropic PHP SDK 0.6.0: platform clients**

Version 0.6.0 of the Anthropic PHP SDK (`anthropic-sdk-php`), released on 2026-02-19, added three clients at once: a Bedrock client, a Foundry client and a Vertex client. Other clients came in later releases. The Bedrock Mantle client appeared in version 0.11.0 (2026-04-07), and the AWS client for Claude Platform on AWS appeared in version 0.21.0 (2026-05-11).